A fitness studio teaches classes on Zoom, and its developer wants the instructor's camera alone for a highlights tool.

Zoom RTMS, which streams live meeting media over WebSockets, supports subscribing to one participant camera stream at a time. The Zoom Plugin's RTMS connection reference, in Anthropic's knowledge-work-plugins repository, lays out the flow:

1. Open a video media socket with `data_opt = VIDEO_SINGLE_INDIVIDUAL_STREAM`.
2. Subscribe to the `PARTICIPANT_VIDEO_ON` and `PARTICIPANT_VIDEO_OFF` events.
3. When an event arrives, choose the wanted `user_id`.
4. Send `VIDEO_SUBSCRIPTION_REQ` on the signaling socket, the control connection.
5. Wait for `VIDEO_SUBSCRIPTION_RESP`.

The newest successful subscription replaces the previous participant stream, so subscribing to a student would drop the instructor. Before hard-coding message numbers, he should use the protocol definitions, because the March 2026 changelog did not publish numeric values for the new message types.